**Q: The Microsoft 365 connector reads our SharePoint files fine in Claude Desktop, but can Claude also make a sharing link or work with SharePoint lists? I don't see it doing either.**

It can, once an administrator turns those tools on. The Microsoft 365 card on the Claude for Government Config page has an **Optional tools** field with two choices: **SharePoint lists and page publishing** and **Sharing links**. Both are off by default, and both need Claude Desktop 19.9903.0 or later.

The tools that make changes also need a write permission selected under **Access** and approved on the Entra app registration. `Files.ReadWrite.All` covers creating sharing links for people in your Microsoft tenant and publishing SharePoint pages, and `Sites.ReadWrite.All` covers adding, editing, and deleting SharePoint list items.